`enforcement_actions`, `enforcement_status` and `programs` belong to Anthropic: it sets all three on a Claude API user profile (the record for one end customer), and your create request must not include them. The two enforcement fields report restrictions or bans that Anthropic has open on that user profile. A sample response for a newly created profile contains:

```json
{
  "enforcement_status": "unrestricted",
  "enforcement_actions": []
}
```